**Is there a security check for uploaded skills and plugins?**

*Our people upload skills and plugins to Claude. Can a role include some kind of check on those?*

There is a capability for it. Custom roles on Claude Enterprise plans include Skill and plugin security scanning, which gives members the ability to run a scan on skills and plugins when they are uploaded. The purpose of the scan is to catch possible security concerns. It is listed separately from Create skills, the capability for creating or uploading custom skills. Like other capabilities, it must be enabled for the organization before a custom role can grant it, and it applies to members set to "Custom."